**Incident review (illustrative): the export that disappeared and the summary with gaps**

*Background.* An agent on a self-hosted Claude Managed Agents server wrote a weekly backlog summary. It pulled tickets through a Model Context Protocol (MCP) server, which is a service that gives agents tools for working in another system. The tool that it called returned every open ticket in one response.

*First symptom.* For a few weeks, the summaries left out tickets that were present in the tracker. The responses measured around 6 MiB, so the team ruled out size as a factor. That reasoning was wrong. A response that fits under the 8 MiB limit is accepted, but long results are shortened, and the model might read only a portion of what came back.

*Second symptom.* The backlog kept growing, and one Monday the agent reported an error where the ticket data should have been. The host was still on the allowlist and no settings had changed. Calling the tool directly showed a response of about 9 MiB.

*Explanation.* The self-hosted server refuses any MCP response over 8 MiB. It doesn't trim such a response down to the limit and pass along the beginning. The model reads an error instead of the tool's result, so none of the tickets reached it that day.

*Actions.*

1. The runbook now lists response size as one possible cause to check whenever an error appears in place of an MCP tool's result.
2. The tool's owners changed it to return tickets for one project per call.
3. Reviewers no longer treat a response under 8 MiB as proof that the model read all of it.